Ravi, a procurement analyst, adds up a price column from a Claude project report and cannot reconcile it with what the company was billed.

The column is `attributed_list_price` from Get Project Usage, the beta Claude API endpoint `GET /v1/organizations/analytics/projects` (Claude Enterprise plan, `read:analytics` key scope, new projects experience). It is the list-price (rate-card) value of the requests that sessions made in the project. Because it is undiscounted and does not tie to billed spend, the mismatch is expected.

The value is a decimal string in the minor unit of `currency`, so `"4000"` in USD is $40. It is null under the same conditions as `estimated_overage_spend`: spend reporting is not enabled for the organization, or spend data is temporarily unavailable. The `currency` field is an uppercase ISO-4217 code that is always "USD" when either amount is populated and null when both are null.